**Reading `input_transformations` after an honest replay**

The `input_transformations` array in a Claude API response is where dropped thinking blocks are reported when a request carries the `thinking-binding-controls-2026-08-01` beta. For an honest replay, meaning a conversation whose thinking block goes back with all earlier history unedited, the expected value is:

```text
input_transformations: []
```

The self-test of the Python probe `drop_block_probe.py` expects this on its second request, on models with preserved thinking such as Claude Mythos 5.1. An empty array alone does not prove the check is running; the self-test's edited replay supplies that proof.